Step 5 of the Claude Cookbook recipe "Using Haiku as a sub-agent" (published March 13, 2024) is the extraction stage. Claude Haiku 5.5 models act as sub-agents, meaning helper models that each complete one narrow piece of a larger job. Every call receives the earnings PDF for a single quarter of Apple's 2023 financial year, along with an extraction prompt written earlier by Claude Opus 5.5 in its role as orchestrator. The recipe is written in Python and calls the Claude API through the `anthropic` library.